**Q: My understanding is that the AppScreens plugin for Claude only makes store screenshots and has nothing for reviewing or testing them. Correct?**

No, its scope is wider than that. Creating editable App Store and Google Play screenshots is what the AppScreens listing in the Claude marketplace describes first, but the same listing says the plugin also includes four other things: screenshot inspiration, screenshot audits, A/B test planning and release preparation. Reviewing is covered by the audits, and testing is covered by the A/B test planning. Each of the four has a matching skill in the plugin, named screenshot-inspiration, screenshot-audit, screenshot-ab-test and app-release-prep.